Amazon Bedrock is the sole exception to the rejection of the earlier `computer_20251124` computer use tool by Claude Fable 5.2 and Claude Mythos 5.2. Both models accept that tool there, while every other platform returns a 400 `invalid_request_error`. When calling Bedrock's InvokeModel API, place the beta value in the request body:

```json
{"anthropic_beta": ["computer-use-2025-11-24"]}
```